**Q: We trim old messages and add a tool halfway through long sessions. Claude Fable 5.2 now says a `thinking` block has an invalid `signature`. Is our data corrupted?**

Your edits explain it. Claude Fable 5.2 runs a prefix check on each request, which catches edits to earlier turns. If you change `system`, `tools` or earlier messages mid-conversation, the thinking that already follows the change becomes invalid. A later request that sends that thinking back receives a 400 error that begins like this:

```text
messages.5.content.0: Invalid `signature` in `thinking` block. The block is bound to a different conversation.
```

Both your trimming and the added tool are such changes. Resending the same body won't clear the error. The message names two ways out: remove the block, or set `thinking.block_binding.prefix_mismatch_behavior` to `"drop_block"` (beta header required).